**Getting review findings onto a PR from an interactive session**

To have bug findings land as a comment on a `github.com` pull request while you work in an interactive Claude Code session (v2.1.227 or later), start ultrareview on the PR and choose **Run and post the findings to the PR as me** in the dialog that appears before launch. Ultrareview is the research preview cloud review behind `/code-review ultra`. If you want that choice already selected when the dialog opens, use the `--post` flag, and expect to confirm the launch anyway:

```text
/code-review ultra 1234 --post
```